**Q: Okay, so Claude writes a review in the Claude Code Base Action's PR example. How does that text actually end up on the pull request?**

A follow-up step posts it. That step uses `actions/github-script@v7` and runs only when the Claude step, whose id is `code-review`, reports success:

```yaml
if: steps.code-review.outputs.conclusion == 'success'
uses: actions/github-script@v7
```

Its script loads the execution log, the JSON file whose path the action exposes as the `execution_file` output:

```js
const fs = require('fs');
const executionFile = '${{ steps.code-review.outputs.execution_file }}';
const executionLog = JSON.parse(fs.readFileSync(executionFile, 'utf8'));
```

After searching the parsed log for review text, the script calls `github.rest.issues.createComment` to add a PR comment. That call happens only if review text was found.